# Decision guide: is AI Capabilities and Limitations the right material for you?

Claude Academy's course AI Capabilities and Limitations has a defined subject and a defined scope. The situations below show when it fits.

**You want to learn how to collaborate with AI.** That is the job of the 4D Framework, which also goes by the name AI Fluency Framework. Its subject is you, the human collaborator.

**You want to understand how AI is able to work with you.** Take AI Capabilities and Limitations. Its subject is the machine, and it offers a mental model built on four core properties of generative AI.

**Your interest is in a form of AI that isn't generative.** Note the scope before you start. In this course the word "AI" means generative AI specifically. The course draws that line early, explaining how generative AI differs from other forms of AI before it turns to the four properties. Its account of those properties is an account of generative AI.

**You worry that the content will expire when models improve.** The course addresses this concern in its introductory lesson and describes its material as durable. Its reasoning is that better models move the boundaries while leaving the properties themselves unchanged.

| Your question | Where to look |
|---|---|
| How do I collaborate with AI? | The 4D Framework |
| How is generative AI able to work with me? | AI Capabilities and Limitations |